A student making her first contribution to the Anthropic C# SDK converts a value from a fixed set of choices into text and compares it with the expected word. The two look alike, yet the check is always false.

She called `ToString()` on an SDK enum, and that method returns JSON with the quotes included. The CLAUDE.md contributor guide in anthropics/anthropic-sdk-csharp says never to compare enums that way, and gives two accepted forms:

```csharp
x.Value() == Enum.Member
x.Raw() == "wire_value"
```

The first compares against the typed member and the second against the string sent on the wire. The guide adds a warning about the first: when the API returns a value the SDK doesn't know, `Value()` is an undefined member, and that member can't be re-serialized.